**Could a pop-up notification on the desktop really hijack my computer-use agent?**

It can try, so design for it. In the beta computer toolset of the Claude Python and TypeScript SDKs, what appears on the screen steers the next action of the model you run, such as `claude-opus-5-6`. A webpage or a notification can attempt to get text typed into the wrong window, or to set off an action with real effects.

Treat everything on the screen as untrusted. That includes material that is easy to overlook, such as window titles and clipboard text. Your driver and the code around it shouldn't run any of it or pass it along without checking it first. The SDK doesn't take this step for you.